Showing users a recap of a long chat can look like a free by-product of automatic summarization, but the text that the Claude Messages API writes may include confidential values. This remains possible on Claude Sonnet 5.6 and Claude Opus 5.6, even though their default prompt asks Claude to omit anything that system messages or the system prompt mark as not to be revealed. The text in question is the summary inside the `compaction` block from beta threshold compaction (`compact_20260112`), and an application should keep it away from end users.